**Reply to a colleague: "Can't we just test everything on our Claude endpoint?"**

Hi Wen,

You asked whether we could throw every speed-up at the contract summarizer and keep the winner. The Claude API latency method for weighing many changes against each other is the measured search, and it has three entry conditions: an eval that covers this workload, a real wish to compare many changes, and a budget for measuring that is approved or about to be. We have the first two, and Amara approves the third this week. If any one were missing, we would try one change instead.

"Everything" can't mean every lever crossed with every other, because no real eval can afford that. The search goes in stages for each workload.

Once the plan is agreed, no candidate runs yet. We run the baseline, which is our current setup, write down five decision rules, and price the plan with the final re-run held back.

The comparisons follow in a fixed order. Caching is measured first. Model, effort and thinking are then swept together, and each mix of those three is called a configuration. Every other change gets one measurement. Last, we try combinations, meaning sets of changes switched on together, on the best configurations.

The re-run we held back comes at the end. By then we will have chosen two results, the best at no more than today's cost and the best within our cost limit per task. Both run again in a fresh pass, a pass being several configurations run interleaved over the same tasks. That pass supplies the numbers we report, and Amara decides from them, so please don't circulate figures from earlier stages as the outcome.

Jonas